Who is allowed to change the assistant? At a marina's berth-management company, the Go web server both edits the Claude assistant's setup and launches its runs, and the team wants a clear line between those jobs.

Claude Managed Agents work divides into two planes. The control plane covers creating and updating agents (stored assistant definitions) and environments. The Anthropic CLI owns it, with version-controlled files synced by `ant apply`. The data plane covers starting sessions, the individual runs, using the stored agent ID. Application code owns that part.

For the marina, the web server drops its create and update logic. It loads the saved ID and calls `client.Beta.Sessions.New` from the Anthropic Go SDK with:

```go
Agent: anthropic.BetaSessionNewParamsAgentUnion{OfString: anthropic.String(storedAgentID)},
```

If the company ever must provision programmatically, creation in Go code is available, but in production that call goes in setup rather than in the request path.